**Preparing to swap the agent, archive or delete**

Three operations on a Claude Managed Agents session (beta) share a prerequisite: an `agent` update, an archive and a delete all call for closing the dynamic workflow runs first. Asking the agent to stop them, through a `user.message`, is one route. Letting them finish is the other, although a paused run might stay open instead of ending. Archive and delete add one condition, an `idle` session. Either route is complete once each run has sent `workflow_run.status_ended`.